**Claude 1 and Claude Instant: notice date and retirement date**

Anthropic's Claude 1 and Claude Instant models left service together. Developers using them were notified on September 4, 2024 that the models would be retired, and the retirement took effect on November 6, 2024. In Anthropic's model lifecycle, "retired" means that a model is no longer available for use, so requests to it fail. These dates apply to Anthropic-operated platforms such as the Claude API; partner-operated platforms such as Amazon Bedrock set their own retirement schedules.